A developer at a property-management software firm writes a check that pages the on-call person whenever an expected security sign-off fails to show up in the logs from the firm's Claude organization. It pages often, and the record sometimes appears a while later.

Detection rules for Security posture should fire on an activity that has been stored, never on the absence of one. A missing record has two innocent explanations. The activity may be late, or the change may be one that the Compliance API Activity Feed does not record.

The developer replaces the check with rules that match stored activities in the firm's security information and event management (SIEM) system, for example an `org_security_control_attestation_updated` activity whose `action` is `lapsed`. Comparing stored activities with current Security posture results is a separate check from these alert rules.